**Agent SDK: is `Edit(/secrets/**)` an absolute path? It starts with a slash.**

No, and the leading slash misleads many people who are used to shell paths. In the Claude Agent SDK's `allowed_tools` and `disallowed_tools` options, one slash anchors the pattern to the session's working directory, and two slashes make it absolute:

- `Edit(/secrets/**)` matches the `secrets` folder that sits inside the working directory.
- `Edit(//secrets/**)` refers to `/secrets` on disk.

So a Python deny rule aimed at the top-level `/secrets` directory needs the doubled slash:

```python
from claude_agent_sdk import ClaudeAgentOptions

options = ClaudeAgentOptions(
    disallowed_tools=["Edit(//secrets/**)"],
)
```

That rule restricts Claude's file tools only. A script that Claude runs can still open files under `/secrets` and write to them.